Sarah Kummerfeld, Chief Scientific Officer of the Garvan Institute of Medical Research, was asked in Anthropic's customer Q&A about the common concern that AI will shrink research teams. "I don't see our workforce shrinking," she replied. What she expected was a change in the nature of the work. AI agents can handle menial tasks, she said, and the roles involved will shift to much more high-level thinking.